**Q: A teammate's code creates the Claude client in Python without passing any key, and it still works. Where do the credentials come from?**

They come from the environment. When you construct the Anthropic Python SDK client for the Claude API with no arguments, it resolves credentials on its own:

```python
import anthropic

client = anthropic.Anthropic()
```

There are three possible sources: the `ANTHROPIC_API_KEY` environment variable, the `ANTHROPIC_AUTH_TOKEN` environment variable, or a profile created by running `ant auth login`. Your teammate has one of these set up on their machine. This no-argument form is the preferred pattern for local development, and it is the one to choose over hardcoding a key in your code.